**Is it fine to start my app with `-Danthropic.apiKey=...` on the `java` command line? It seems like the easiest way to keep the key out of my code.**

Use the environment variable instead. The `-D` flag sets a Java system property, and the Anthropic Java SDK does read `anthropic.apiKey`, but the flag puts your secret on the command line. Other users of the same computer might be able to read it there.

Set `ANTHROPIC_API_KEY` for an API key, or `ANTHROPIC_AUTH_TOKEN` for an access token, and let the client pick it up:

```java
import com.anthropic.client.AnthropicClient;
import com.anthropic.client.okhttp.AnthropicOkHttpClient;

AnthropicClient client = AnthropicOkHttpClient.fromEnv();
```

Drop the flag when you switch, because a system property takes precedence over the matching environment variable.